**Writing a parser for Access Transparency checkpoints. What pieces should it pull out?**

A checkpoint of the Access Transparency log (beta) is a short text document that states three things:

- the log's origin, `axt.anthropic.com/<your organization UUID>`
- the log's current size
- the root hash of the Merkle tree, which commits to every leaf

It also carries a signature from one or more of the log's signing keys, so don't assume there is exactly one signer. Anthropic publishes a new checkpoint whenever the log grows. The log follows the C2SP tlog-tiles format, so existing tooling for that standard can parse its checkpoints and may save you from writing the parser.